**We haven't worked out where our part revision lives yet. I assume the Claude for Manufacturing plugin just leaves that line out of the plant profile until we know?**

No, the line stays in. In the plant profile's `### ERP scope` section, a line that has not yet been answered says **not set**, and it also goes on the gaps list, the list of things still missing from the setup. Your Part revision line would therefore read:

```markdown
- **Part revision:** not set
```

The `onboarding` skill's ERP scope reference (`erp-scope.md`) says such a line is never omitted, and gives the reason: an omitted line reads as "nothing to configure." Writing **not set** shows that the question is still open for your plant.